**Q: I assumed ClassDojo only uses Claude for lesson content. Does it play any part in who gets into a school's space?**

It does more than lesson content. ClassDojo also applies Claude to safety and identity verification. Claude powers conversational verification flows whose purpose is to ensure that only authorized users can access school spaces. Anthropic's ClassDojo case study describes the flows as improving security while creating a more natural user experience. This use is listed alongside other Claude-powered ClassDojo products, such as the Sidekick teaching assistant for teachers and the Dojo Tutor tutoring product.